**`<explanation>` and `<is_correct>` in the Cookbook RAG evaluation**

The `<explanation>` tag holds the judge model's reasoning and the `<is_correct>` tag holds its true or false verdict in the end-to-end evaluation of the Claude Cookbook guide on Retrieval Augmented Generation (RAG), published July 2, 2024. The judge, Claude 3.5 Sonnet in the recorded run, fills both after comparing the Generated Answer from the RAG system with the reference, called the Correct Answer. A shortened output looks like this:

```
<content>
<explanation>The Generated Answer is correct. ...</explanation>
<is_correct>true</is_correct>
</content>
```